`toolset_name` travels in both directions when Claude uses the browser use tool (`browser_toolset_20260801`) through the Messages API. Claude sets it to `"browser"` on each member `tool_use` block, and your application echoes it on the matching `tool_result`. It doesn't say which action is wanted; the block's `name` does that.

```json
{
  "type": "tool_use",
  "id": "toolu_01NRLabsLyVHZPKxbKvkfSMn",
  "name": "navigate",
  "toolset_name": "browser",
  "input": { "url": "https://example.com/docs" }
}
```